**NumbersGame plugin for Claude: it runs on MCP servers plus a skill, right?**

Right. NumbersGame, the plugin in the Claude plugin marketplace for QuickBooks Online and Xero bookkeeping, works through two kinds of component: the NumbersGame MCP servers and a skill called NumbersGame Wizard. MCP stands for Model Context Protocol, and a skill is a packaged capability that Claude can use. The marketplace listing names the servers in the plural and names a single skill. It says that the plugin's bookkeeping work, which includes month-end close, book reviews, bank feed coding, reconciliations and client reports, is carried out "through the NumbersGame MCP servers and the NumbersGame Wizard skill."